**Q: I've been coding for years, and my agent keeps handing me something plausible that isn't what I wanted. I heard someone at CodeRabbit has a theory about why. What is it?**

David Loker, VP of AI at the code review platform CodeRabbit, placed the cause upstream of the model. In Anthropic's May 27, 2026 article on the company, he explained that developers internalize knowledge as they gain experience and assume a coding agent shares it. "We're not even aware that we're assuming those things," he said. Requirements that feel obvious never get written down. The agent then fills each gap with whatever it considers plausible, and that guess often diverges from what the developer had in mind.